**Worked example: a blood pressure endpoint in the clinical-trial-protocol skill**

One example endpoint in the clinical-trial-protocol skill (Anthropic's anthropics/healthcare repository) is "Mean change from baseline in systolic blood pressure at 6 months". Assume a randomized trial with this as its only primary endpoint.

1. **Population.** The primary analysis uses Intent-to-Treat (ITT): all randomized participants, none excluded. A participant assigned to the intervention arm who actually received the control is still analyzed in the intervention arm. The skill regards this as conservative and as preserving randomization.

2. **Summaries.** Section 9.4, about 400 lines spanning 9.4.1 to 9.4.9, opens with the general approach. Blood pressure is continuous, so it is described by mean ± SD, median, range/IQR, min and max. A categorical variable such as sex is shown as n (%). Alpha is 0.05, two-sided unless specified, with 95% confidence intervals (CIs) for treatment effects.

3. **Model.** A continuous endpoint calls for analysis of covariance (ANCOVA):

```
Y = Treatment + Baseline_Value + Age + Sex + [Stratification_Factors] + Error
```

The output is least squares means, the treatment difference, its 95% CI, a two-sided p-value and the effect size.

4. **Multiplicity.** No adjustment applies to this primary endpoint. Had there been several primary endpoints, the protocol would need an adjustment method or a hierarchical testing order.

5. **Sensitivity analyses.** The listed checks are per-protocol, complete case, alternative missing data methods and unadjusted analyses.

6. **Per-Protocol (PP) support.** If the dose threshold is set at the example value of 80%, someone who received 70% of planned doses stays in ITT but falls outside PP. PP also requires all required efficacy assessments and no major efficacy-affecting deviations, with "major" specified in the protocol. Its estimate reflects ideal adherence and is supportive.